**Fixing a garbled screen versus starting over in Claude Code**

A scrambled or half-empty display in Claude Code's research-preview fullscreen rendering needs a redraw, not a reset. On v2.1.280 or later, press `Ctrl+L` and both the conversation and whatever you have typed survive. If your terminal forwards `Cmd+K` to Claude Code, that shortcut has the same effect. In iTerm2 the terminal intercepts `Cmd+K` and wipes its screen, and Claude Code notices and paints the conversation again. When you actually want to begin a new conversation, the command is `/clear`.